**Incident review: false pages from a Claude Managed Agents alert rule**

*What happened.* The on-call engineer was paged eleven times overnight for sessions that had finished their work. Claude Managed Agents reports session activity as typed events, and the new alert rule fired on any event whose name sounded like a stop.

*Cause 1: termination was read as failure.* `session.status_terminated` is sent when a session completes and also when it ends in error. The event establishes only that the session is irreversibly unusable from then on. Nine of the pages came from this rule.

*Cause 2: idle was read as a hang.* The other two pages followed `session.status_idle`. That event has a `stop_reason` attached, which explains why the agent stopped working: it may want a `user.message` before continuing, it may be blocked on a `user.custom_tool_result` or `user.tool_confirmation`, or the session may have reached its budget cap. The rule never looked at the field.

*What the rule missed.* Two events do report trouble, and they say different things. `session.error` means an error occurred during processing. `session.status_rescheduled` means the error was retryable and the session is (re)scheduling, ready for the orchestration system to pick it up. When the agent is actively working, the stream shows `session.status_running`.

Workflow runs have an error event of their own. `workflow_run.error` arrives for an error of a run, or for a start that the server refused. A run that ends emits `workflow_run.status_ended`, which carries `result`.

*Actions.*
1. Stop paging on `session.status_terminated` alone, and use it to mark the session as closed to further use.
2. Route `session.status_idle` by its `stop_reason`.
3. Alert on `session.error` and `workflow_run.error`.
4. Count `session.status_rescheduled` events on the dashboard.